For the computer use tool and the browser use tool, defining by value is unavailable during the Claude API's `inline-tools-2026-09-15` beta. That beta otherwise lets a `tool_addition` block carry a full tool definition inside a `role: "system"` message. These two tools follow the by-reference route: they are declared in the `tools` array, which stays as the first request sent it, and a later message adds them by reference when the conversation needs them.